**Do I write my own error handling for wrapped MCP calls?**

*Does a failing MCP tool need a try/except from me so the session gets some answer back?*

For errors that the server reports, the worker already does this. In a Claude Managed Agents (beta) self-hosted sandbox where MCP tools are wrapped as custom tools, a tool error from the MCP server is posted as an error tool result, which the model receives and can react to.

An error also appears when the response holds MCP content that has no tool result equivalent. Audio blocks and resource links are examples, so a tool that returns them surfaces as an error.

A server that hangs is the case to configure yourself: set a timeout on the MCP client for a faster and clearer failure.